For a weekly staff newsletter, a brewery's developer wants two lists from the company's Claude Enterprise organization: brand-new plugins and fresh releases of existing ones.

Three events on the Compliance API Activity Feed cover this:

- `claude_plugin_created`: a plugin is created by an upload, through the Plugins API or in claude.ai, or by an accepted request to publish.
- `claude_plugin_version_created`: a version is stored.
- `claude_plugin_updated`: a new version is uploaded to an existing plugin.

The first event fills the "new" list and the third fills the "fresh release" list. Plugins created by a Git synchronization need separate handling, because they emit only `claude_plugin_version_created` and never `claude_plugin_created`. To include them, the newsletter script can treat a stored version for a plugin ID it has not seen before as a candidate for the "new" list.